A travel agency has three codebases that call Claude: an async Python service that plans itineraries, a TypeScript backend for its chat widget, and an older PHP booking site. An engineer is about to hand-write code in each one to read replies piece by piece.

The Anthropic SDKs already support streaming, in which the Claude Messages API sends a response incrementally as server-sent events. The Python SDK and the TypeScript SDK each offer multiple ways of streaming. The Python SDK allows both sync and async streams, so the itinerary service can stay asynchronous. The PHP SDK provides streaming through `createStream()`, which is the method for the booking site to call. Each SDK's own documentation gives the details of its streaming options.